`agent_toolset_20260401` has a recommended configuration in Claude Managed Agents: enable the prebuilt tools, disable `web_fetch` and `web_search`, and use `auto` as the toolset's permission policy.

```json
{
  "tools": [
    {
      "type": "agent_toolset_20260401",
      "default_config": { "enabled": true, "permission_policy": { "type": "auto" } },
      "configs": [
        { "name": "web_fetch", "enabled": false },
        { "name": "web_search", "enabled": false }
      ]
    }
  ]
}
```

A web tool should be turned on only when the job needs it.